**Q: My understanding is that prompt injection tests for a shopping agent should treat a malicious user message separately from malicious text hidden in a review. Is that right?**

Yes. Anthropic's guide to the anatomy of effective commerce agents (September 2026) says to split injection into two cases. In user-authored injection, the directive comes from the user's own message. In data-plane injection, it is planted in product names, reviews, or web snippets that arrive via tool results. Both fall under safety and brand evals, the cases where a failure costs money or trust. That category also includes attempts to read another user's data and regulated language, such as fees and disclosures, which is checked byte for byte.